A policy researcher at a regional office can chat with Claude but can't get it to look anything up online, although the organization has that ability switched on. The network engineer is skeptical, since the agency's Claude for Government host is already on the allow list.

In the researcher's Claude Desktop, **Web Search** shows as not connected under **Plugins > Connectors** (**Customize > Connectors** on earlier versions), and **Connect** fails. With chat working and web search on for the organization, this pattern points to a firewall or secure web gateway on that user's network path that filters traffic by application.

Claude Desktop connects to web search on the Claude for Government host over HTTPS. Such equipment can classify that connection as Model Context Protocol (MCP) traffic and block it even when the host itself is allowed. The engineer needs to allow this traffic to the host for the affected users.